**What the value `"agent.message"` requests when a stream opens**

For a live preview, a Go client of Claude Managed Agents has to ask for partial message text at the moment it opens the session's event stream. The string `"agent.message"` names that kind of delta. It is typed as `anthropic.BetaManagedAgentsDeltaType`, part of the SDK's beta surface, and is placed in a slice. Once the deltas flow, the SDK's event accumulator joins them. The option that receives the slice is `EventDeltas`:

```go
EventDeltas: []anthropic.BetaManagedAgentsDeltaType{"agent.message"}
```